**Giving people admin rights on a Claude apps gateway without API keys**

Machines should reach a Claude apps gateway's admin endpoints with API keys, but people can use their normal gateway JWT instead. Membership in a designated identity provider group, carried in the token's `groups` claim, lets them both read and change spend limits, and the audit log identifies them as `oidc:<sub>`. Designate those groups in `gateway.yaml` with `admin.admin_groups`, and leave no entry blank, because the gateway will not boot with an empty one.

```yaml
admin:
  # Members of this IdP group get read and write admin access.
  admin_groups: [platform-finops]
```